# Code review: a Claude Code cleanup script

A teammate proposed this script for Linux hosts that share a home directory. It targets two Claude Code messages: "Sandbox mask files left behind at write-deny paths" and "Two Claude Code config files exist".

```bash
rm /home/you/project/.claude/settings.local.json
rm /home/you/.claude/.config.json
claude
```

**Line 1 needs preconditions.** This is a sandbox mask file, a 0-byte read-only placeholder at a write-denied path. Sessions leave one when killed, or when they exit with a sandboxed command still running. A placeholder that a sandbox is still using forms part of its write protection. Before deleting, quit every session that can write there: those in the project, in a worktree of it, or with it added as a working directory. Include background sessions and any session whose `/status` showed the warning, then let leftover commands finish.

**Line 1 may be incomplete.** The warning names at most three files and counts the others. Rerun `claude doctor` in the same folder for the next ones. Confirm if `rm` asks about a write-protected file.

**Line 2 should be a move.** Moving the unwanted config file out of its folder lets you restore it. Beforehand, update every host to the version the message names (such as 2.1.319) or later, since an older one can write a moved `.config.json` back. Then stop Claude Code processes on all hosts.

**Line 3 is premature.** No host should start Claude Code while any host lists the file at its old path.

Run these by hand once the preconditions hold, assuming `.config.json` is the unwanted file:

```bash
rm /home/you/project/.claude/settings.local.json
cd /home/you/project && claude doctor
mkdir -p /home/you/config-backup
mv /home/you/.claude/.config.json /home/you/config-backup/
```